**Surviving a claude.ai usage limit mid-workflow**

Reaching your claude.ai usage limit partway through a dynamic workflow (a Claude-written script that runs many subagents) doesn't have to cost you agents. When the run qualifies, Claude Code stops starting new agents and holds the ones that hit the limit, then reruns them shortly after the reset so the run carries on unattended. Older releases let those agents fail. The versions with this usage-limit pause are Claude Code v2.1.271 and later, and in the Desktop Code tab, v2.1.319 and later.